**Which host answers when Anthropic fetches SPIRE's keys?**

In discovery-mode federation with the Claude API, Anthropic retrieves a discovery document and a JSON Web Key Set to check each JWT-SVID, SPIRE's signed JWT for a workload. The SPIRE OIDC Discovery Provider serves both. Its host must agree with the issuer URL that SPIRE Server puts in tokens through `jwt_issuer`, so an issuer of `https://oidc-discovery.prod.example.com` requires that hostname to be listed on the provider's side as well. The provider setting that holds it is `domains`:

```text
domains = ["oidc-discovery.prod.example.com"]
```